`--format yaml` is a poor choice for scripts that consume lists or streams from the Anthropic CLI (`ant`), because its shape depends on the CLI version. In `ant` 2.17.0 the YAML form of lists and streams changes to one YAML list, so a parser written for the earlier form meets different output. Scripts should read lists and streams as `jsonl` instead.

```sh
ant beta:sessions:events list --session-id session_01... --format jsonl
```